At a retail chain, sales figures live in one database, inventory in a second and staffing in a third. Regional managers email the analytics team with questions such as which stores ran out of stock during their busiest weeks, then wait days for a spreadsheet. Fatima, who administers the company's internal chatbot, wants managers to ask these questions directly.

The Model Context Protocol (MCP), an open-source standard for connecting AI applications to external systems, can enable this. With MCP, enterprise chatbots can connect to multiple databases across an organization, so that users can analyze data using chat. Fatima's team would create MCP servers, the components that expose data and tools, for the three databases. The chatbot would act as an MCP client, meaning an application that connects to MCP servers. Managers could then analyze sales, inventory and staffing data in a conversation.